The team behind an IT help-desk assistant is moving it from the Claude API to Amazon Bedrock. Their Python code for `claude-fable-5-2` passes `fallbacks=[{"model": "claude-opus-4-8"}]` so that a declined ticket gets a second attempt on another model, and they want to keep that behavior after the move.

Server-side refusal fallbacks are a beta in which the API itself re-runs a refused request on the fallback model within the same call. The `fallbacks` parameter is unavailable on Amazon Bedrock, Vertex AI and Microsoft Foundry, and it is not listed as supported on Claude Platform on AWS. On those four platforms, the replacement is `BetaRefusalFallbackMiddleware`, which handles fallback on the client side. The team drops the `fallbacks` parameter from its requests and registers `BetaRefusalFallbackMiddleware` on the SDK client instead.